An operations associate at a DAO finished adding the organization's wallets to TRES Finance yesterday. Before checking the balances, she needs TRES to fetch fresh figures from the chain. TRES calls this on-chain data collection a "Commit", and the TRES Finance plugin for Claude Code triggers it with the `tres-data-collection-commit` skill.

The skill works on wallets that are already onboarded. For those, it pulls balances, syncs wallets and refreshes on-chain data. Its place in the onboarding flow matches her position: it comes after `tres-wallets-upload`, which adds wallets and exchange accounts, and before `tres-asset-balance-validation`, which validates TRES wallet balances against DeBank. Had her wallets not been added yet, the upload skill would have come first.